**Relaying an agent's system notifications (Claude Agent SDK)**

Getting an agent's system notifications into Slack or another outside service takes a callback that receives each one and sends it on. That callback has no influence on what the agent does, so its return value is simply `{}`. The Claude Agent SDK delivers these notifications to hooks registered for the `Notification` event, with no matcher required. In Python the entry is `"Notification": [HookMatcher(hooks=[notification_handler])]`; the TypeScript form follows, with `notificationHandler` as your callback.

```typescript
const options = {
  hooks: {
    Notification: [{ hooks: [notificationHandler] }]
  }
};
```